# Anatomy of a policy-starter Draft

The `policy-starter` skill, part of the ai-governance-legal plugin in Anthropic's claude-for-legal GitHub repository, instructs Claude to draft an internal AI usage policy for attorney review. The draft follows a fixed layout, described here from top to bottom.

**Reviewer note.** This block sits above the header and follows the `## Outputs` section of the practice profile, the plugin's configuration file describing the team. It has five lines: Sources, Read, Flagged for your judgment, Currency and Before relying.

**Sources block.** Directly under the header comes a table of the model policies, guidance and regulations the draft drew from. Its four columns are Source, URL, Accessed and What the draft took from it.

**Executive summary.** Three paragraphs is the ceiling. They explain what the policy does, whom it binds, and what the reader has to do before it takes effect.

**Policy sections.** Only the sections the user chose from the scope checklist appear, and they keep the checklist's order. Each one opens with a header and scope sentence, sets out substantive rules adapted from the cited model policies, attributes a rule inline where it was adapted from a specific document, and finishes with open questions.

**Adoption checklist.** The draft ends with a list of what must happen before the policy is adopted. Claude is told to pull these items from the practice profile's governance team and escalation section and not to invent them. Typical entries include review by the general counsel (GC) or managing partner, review by IT/security, and setting an effective date.